Anthropic's CI (continuous integration) stage includes a round of testing focused on invariants, which are conditions that must always hold, such as "user A can never read user B's data." This round triggers additional manual reviews. Anthropic also combines its agentic scans with SAST (static application security testing) tools, which post directly on pull requests, according to Deputy CISO Jason Clinton's July 21, 2026 article.